**Approving or denying what members want to publish**

After a member of a Claude Team or Enterprise organization asks to publish a plugin or skill to the organization, someone who manages the organization's plugins can approve or deny it. Those asks are collected in Organization settings on the Requests tab or page, which opens from https://claude.ai/admin-settings/skills?tab=requests.